**Q: I'm writing error handling for service account updates in the Claude API. Is there a specific 403 code to catch, and where in the response would I find it?**

There is one: `sandbox_egress_restricted`, which the Claude API's Update Service Account endpoint (`POST /v1/organizations/service_accounts/{service_account_id}`) can return with HTTP status 403. Read it from the response body, where it appears as the value of `error.details.error_code`. That code is not the only possible failure, because any method in the Claude API can also return the general HTTP errors. Your handler should expect a 400 as well, which this endpoint returns when the target service account has been archived.